**Q: What is the Bigdata.com thing I keep seeing in the Claude marketplace?**

Bigdata.com is a listing in the Claude marketplace, found at claude.com/marketplace/plugins/bigdata. It supplies financial material for AI use: financial news, SEC filings, earnings call transcripts, company fundamentals, sentiment, market data and stock research. The listing puts citation at the center of its pitch, stating that every answer is cited and that "Every claim traces back to a real source." In practical terms, someone who adds Bigdata.com to Claude and asks about a stock is meant to get an answer tied to specific news items, filings or transcripts, according to the listing's own description.